You set `--google-cloud-project` and `--google-cloud-workspace-id`, yet the `ant` CLI prints a note saying it uses some other credential. That note appears when several credentials are set, and it names the one chosen. For Claude Models on Google Cloud (Anthropic managed), remove the competitors beforehand, because the CLI can pick one over the Google Cloud settings. Clear any API key and authentication token, and drop the configuration profile given by `--profile` or `ANTHROPIC_PROFILE`. A profile that doesn't exist also makes the CLI stop.